**Q: The list showed one `updated_at` for a busy session, and retrieving that session showed a slightly later one. Which do I trust?**

Trust the retrieved value. On the Claude Compliance API list endpoint, `GET /v1/compliance/apps/sessions/local`, `updated_at` (the time of the last retained inference call) is a lower bound. For a session still active at a page boundary, or at the upper end of a `created_at` filter window, it can momentarily lag the session's true last activity.

Retrieving the session, or its messages, reflects the exact latest retained call. The exception is a session with `truncated` set to true, meaning it has more than 100,000 inference calls. There, `updated_at` is only a lower bound and can differ between the list and retrieve endpoints.